**Q: I revoked all the write scopes in Entra, but the write tools are still listed in Claude Desktop. Did the revoke not take?**

Seeing the tools doesn't mean the revoke failed. After the write scopes of the remote Microsoft 365 connector are revoked, the write tools still appear in Claude Desktop on 3P, and calls to them fail.

Removing them from sessions takes a second step: block them in Claude Desktop. Set each write tool to `"blocked"` in the `toolPolicy` of the `m365` entry in `managedMcpServers`. This example blocks three of the write tools:

```json
"toolPolicy": {
  "outlook_send_mail": "blocked",
  "outlook_create_event": "blocked",
  "sharepoint_upload_file": "blocked"
}
```

Claude Desktop removes a blocked tool from Claude's session.